**Q: I manage our developer laptops and want everyone in Claude Code signed in through Anthropic. Is there a switch for that, and does it break anything?**

The managed setting `enforceAnthropicSignIn` does this. It's a Boolean, unset by default, and it requires Claude Code v2.1.329 or later. Turning it on requires either a claude.ai login on Anthropic's API or an Enterprise Admin Console sign-in.

An Enterprise Admin Console sign-in counts only under two conditions together: your organization is listed in `forceLoginOrgUUID` or `allowedAdminConsoleOrgUUIDs`, and `policyHelper` is left unset.

It can break something. The key also stops Claude Desktop sessions that run on a cloud provider or gateway, so check whether anyone relies on those before you deploy it.